**Q: Can I give all of my organization's Claude Tag agents the same gateway access without listing each one?**

You can. In the Claude Tag custom gateway sample (anthropics/claude-tag-wif-gateway-sample), add an `organization_principals` entry keyed by your organization's subject prefix:

```
wimse://identity.anthropic.com/org/<YOUR_ORG_ID>/agent/
```

That prefix is everything in your agents' token subjects up to and including `/agent/`, and it is shown as "Subject prefix" where you register the gateway. The example config includes a commented-out entry. The prefix must be complete and end in `/agent/`, and the gateway refuses to start on any other value. Because of that rule, one organization ID can never match another that merely starts with the same characters.